**We already deploy Claude Code managed settings to our devices. Which policy wins in Claude Desktop Code sessions on Claude for Government?**

That turns on whether your organization's Claude Code settings reach Code sessions. Where they do, Claude Code uses them in place of the Claude Code policy in the device's managed settings, such as hooks and permission rules. The keys Claude Code reads from every admin source are the exception. The restrictions Claude Desktop applies as managed policy hold as well, unless your organization's settings override them.

Where the organization's settings don't reach Code sessions, `parentSettingsBehavior` in those managed settings determines whether Claude Desktop's restrictions, including the sandbox, still apply alongside them.